**When a long build hits the timeout in a Claude Code cloud session, is it just killed?**

*I always thought a timeout meant the process dies on the spot.*

Not necessarily. When a command reaches its timeout in a cloud session in an Anthropic-hosted environment, Claude Code can move it to the background. A command moved this way can keep running, though not forever: Claude Code stops it at its background time limit.

That background limit can be extended through the `BASH_DEFAULT_TIMEOUT_MS` environment variable. Setting it above `1800000` milliseconds lengthens the background time limit as well as the foreground default, which is how long Claude waits for a foreground command. The variable goes in the cloud environment's environment variables.